# Reading the Zoom Plugin's Node.js Meeting Helpers

The rest-api skill of the Zoom plugin, a partner-built Claude plugin in anthropics/knowledge-work-plugins, wraps Zoom REST API calls in small functions named `createMeeting`, `updateMeeting` and `getMeeting`. All three use `fetch`. The shortest is `getMeeting`:

```javascript
async function getMeeting(accessToken, meetingId) {
  const response = await fetch(
    `https://api.zoom.us/v2/meetings/${meetingId}`,
    {
      headers: {
        'Authorization': `Bearer ${accessToken}`
      }
    }
  );

  if (!response.ok) {
    const error = await response.json();
    throw new Error(`Failed to get meeting: ${error.message}`);
  }

  return await response.json();
}
```

**The request.** It performs a GET on `https://api.zoom.us/v2/meetings/{meetingId}` and sends one header, `Authorization`, with the word `Bearer` before the access token. The create and update helpers send a JSON body, so they add `'Content-Type': 'application/json'` as well.

**The failure branch.** When `response.ok` is false, the function parses the response as JSON and throws an Error containing the API's `error.message`. The other two helpers do the same thing with their own prefixes, `Failed to create meeting:` and `Failed to update meeting:`.

**The success branch.** Here the helpers diverge. `getMeeting` returns parsed JSON, from which a caller can read `meeting.topic`, `meeting.start_time` and `meeting.join_url`. `updateMeeting` sends `PATCH` to the same meeting URL, and the skill notes that this method answers a successful call with 204 No Content. Instead of parsing a body, that helper finishes this way:

```javascript
  // PATCH returns 204 No Content on success
  return response.status === 204;
```

A caller of `updateMeeting` therefore receives a boolean rather than a meeting object.